The blaxel-sdk skill, part of the Blaxel plugin in the Claude plugin marketplace, is not limited to creating cloud sandboxes (microVMs). Its description names four more things whose deployment it covers: AI agents, MCP servers, batch jobs and Agent Drives. The skill is also called the Blaxel SDK skill, and it is one of the plugin's two skills.